Rotation of the `ANTHROPIC_IDENTITY_TOKEN_FILE` contents has to stay ahead of the Anthropic SDK's refresh schedule when the JWTs carry a `jti` claim, which Workload Identity Federation treats as single-use by default. The SDK rereads the file at each exchange for a Claude API access token. Finding the same JWT there causes a `jti_reused` failure, and so does a restarted process that submits a token it already exchanged. Replace the token well within the minted Anthropic token's lifetime.